**New to this. I tack a little "answer in one sentence" reminder onto the latest user message, then strip it next turn so history stays clean. Why would that hurt Claude's thinking?**

Stripping it changes a message you already sent. On Claude API models with preserved thinking, such as Claude Fable 5.2, each `thinking` block carries a `signature` recording every message before it, and that includes the user turn with your reminder attached. When the next request sends that turn without the reminder, the record no longer matches, and thinking blocks after that point are invalid.

Status lines and token counts cause the same failure when they are added for one request and then removed or rebuilt with new values. Once text has gone out in a user turn, keep replaying it as sent.